An interface that shows a sent message as pending until the agent picks it up needs a signal from the Claude Managed Agents session stream. Watch for `user.message` events and branch on their processing timestamp, which is the `processed_at` field. With your own `onQueued` and `onProcessed` functions, the TypeScript SDK version looks like this:

```ts
const stream = await client.beta.sessions.events.stream(session.id)

for await (const event of stream) {
  if (event.type === 'user.message') {
    if (event.processed_at == null) onQueued(event.id)
    else onProcessed(event.id, event.processed_at)
  }
}
```